An async tool call in the Claude Messages API can receive several results over time, but a response from Claude has to stand between any two of them. Consider a long job that reports 40% and then 60% before Claude has replied: those two progress updates in a row break the rule. So does leaving a reply out of `messages` because it had no content or was truncated by `max_tokens`. The API rejects such a request before it calls Claude, with the 400 error `each tool_use must have a single result`.